**A less capable model can stand in for the agent's own**

On a self-hosted Claude Managed Agents server backed by `anthropic` (the Claude API), a reply may come from a Claude model chosen by Anthropic, possibly a weaker one than the agent's configured model. This can happen when a safety classifier has declined the request. Unless the agent pins a region for inference, the server requests this substitution without being told to. The mechanism is server-side fallback.